**Q: Short snippets only get me so far. Where can I read complete agents built with the Claude Agent SDK?**

Look at the `claude-agent-sdk-demos` repository on GitHub, under the `anthropics` account: https://github.com/anthropics/claude-agent-sdk-demos. It holds complete example agents, including an email assistant and a research agent, along with others.

The Claude Agent SDK is the Python and TypeScript library for building AI agents that work autonomously. It handles orchestration, tool execution, context management and retries while your code consumes the stream of messages. If your first project was something small, such as an agent that finds and fixes bugs in one file, the email assistant and research agent show the SDK applied to different kinds of tasks.